**Pointing Claude at the right file in a multi-folder project**

*My repo has lots of directories. How should I refer to files when Claude edits them with the text editor tool?*

Write the path out. With the Claude API text editor tool (`str_replace_based_edit_tool`), which lets Claude view and modify text files through commands that your application runs, prompts should state file paths clearly when needed. This matters most when several files are involved or when files sit in different directories, as in your repo.

"Review my helper file" is the less helpful form, since it describes the file without locating it. A better version is "Can you check my utils/helpers.py file for any performance issues?" That request includes the directory and the file name, and it also says what kind of problem to look for.